**Q: Our group finished a research paper and now we have to present it. Can Claude actually help with that, or only summarize the paper?**

It can do more than summarize. Claude Academy has an Education use case called "Turn research into presentations," done in Claude.ai and estimated at about 15 minutes. You give Claude the paper and any supporting data, and it translates the findings into slide outlines and speaker notes. Those materials point out which results are compelling, how the story could be structured, and which visuals would help the audience. Treat what comes back as a framework: you bring the research expertise and build the finished presentation on top of it, while Claude handles the formatting details.